The process-optimization skill in Anthropic's Operations plugin organizes its work around an analysis framework of four numbered steps. Step 1 is Map Current State, step 2 is Identify Waste, step 3 is Design Future State, and step 4 is Measure Impact. The skill is published in the GitHub repository anthropics/knowledge-work-plugins and uses this framework to analyze existing business processes and recommend improvements.